A help-desk lead at a hospital supplier, Ana, has forwarded an announcement to her team that says "client-side checks" are ending and "server-side checks" remain. Nobody on the team can match those phrases to anything they know about Claude Desktop, and one technician guesses it concerns antivirus scans.

Both terms refer to who reviews Claude's actions in Auto mode, the mode in which a safety check blocks actions it judges risky. In announcements about this change, "client-side checks" means the built-in safety check in Claude Code, the engine that runs Claude Desktop's sessions. That check reviews actions when the model provider doesn't, and it ends on February 16, 2027, at 10 AM Pacific Time (18:00 UTC). "Server-side checks" means the review that the model provider performs. Ana's translation for her team is that Claude Code's built-in check ends and the provider's review is what Auto mode relies on afterward.